A debate-practice app plays the opposing side for high school teams. Its developer sends identical motions to four Claude models, changes nothing except the model name, and calls the result an even contest. One hidden setting isn't even.

Effort is the parameter that steers how much a model with adaptive thinking thinks. When a Claude API request leaves it out, each model falls back to its own default:

- Claude Fable 5.2: `high`
- Claude Opus 5.6: `medium`
- Claude Sonnet 5.6: `medium`
- Claude Haiku 5.5: `medium`

Claude Fable 5.2 therefore argued at a higher effort level than the other three. To compare like with like, she sets effort explicitly to one value, such as `medium`, in every request. Before adding another model to the test, she checks whether it has a default effort value in Anthropic's model comparison. A model shown without one doesn't support the parameter.